A customer sends a drawing with the note "like PN-4402-A but 10 mm longer". The toolroom lead who looks after the existing models worries that reusing the older part's file could damage it.

In the claude-for-manufacturing plugin's intake form, this line gets `geometry_path` `B`. That field records how a part's shape reaches the estimate, and `B` means a drawing plus a different prior part whose CAD model is named as the starting point.

At the design step of the `rfq-to-quote` skill, the prior model is opened, the changes are applied, and the result is saved as a new document. The prior model is never overwritten, so the file for PN-4402-A stays as it was. If the prior model is not available, `rfq-to-quote` runs the line as `C2`, building from the drawing, and says so.